**Comparison: `anthropicAws` and `anthropicGoogleCloud` in Claude Desktop**

Two values of the Claude Desktop setting `inferenceProvider` correspond to the providers that Anthropic announced in its changelog on December 10, 2026. The setting names the inference provider, which is the service that model inference is routed through. The announcement addressed organizations that run Claude Desktop on third-party (3P).

| | AWS option | Google Cloud option |
|---|---|---|
| Provider name | Claude Platform on AWS | Claude Models on Google Cloud (Anthropic managed) |
| Setting to change | `inferenceProvider` | `inferenceProvider` |
| Value to set | `anthropicAws` | `anthropicGoogleCloud` |
| Announced | December 10, 2026 | December 10, 2026 |
| Offered to | Organizations on 3P | Organizations on 3P |

The options differ in provider name and in value. An organization that wants Claude Platform on AWS starts by setting `inferenceProvider` to `anthropicAws`. One that prefers Claude Models on Google Cloud (Anthropic managed) starts by setting it to `anthropicGoogleCloud`.

Both values begin with lowercase `anthropic` and continue with the cloud's name in camel case. The AWS value ends in `Aws`, with only the first letter capitalized, even though the provider's name writes AWS in capitals. The Google Cloud value ends in `GoogleCloud`, with no space. The parenthetical "(Anthropic managed)" appears in the name of the Google Cloud provider and not in the name Claude Platform on AWS.